A family office investor wants to know how a stock has moved after past results and whether it looks expensive next to its rivals.

Figures 5-8 of the earnings-preview-single skill's report cover this. The skill is in the S&P Global plugin in Anthropic's anthropics/financial-services repository. Figure 5 is a 1-year stock price line with vertical annotation lines at earnings dates, labeled with the quarter and the 1-day post-earnings move. Figure 6 plots performance versus competitors indexed to 100, with the subject company as a thick solid line and competitors as thinner dashed lines. Figure 7 shows LTM P/E (price over the most recent 4 quarters of EPS) versus competitors as horizontal bars, with the subject in navy. Figure 8 is a table of Ticker, Company, Mkt Cap, LTM P/E, NTM P/E (using the next 4 quarterly consensus estimates), YTD % and 1-Yr %.